Google Cloud (Anthropic managed) is an inference provider option in Claude Desktop on third-party (3P) that uses `claude.googleapis.com` for model inference and the model list. It also needs four hosts for Google auth token exchange, including when a helper script runs `gcloud`: `oauth2.googleapis.com`, `sts.googleapis.com`, `accounts.google.com`, and `iamcredentials.googleapis.com`. The app's other Google provider, Google Cloud's Agent Platform, needs the same four auth hosts allowed on the perimeter firewall.